The compiler rejects a crossword-clue generator written in Go because its author put a bare sentence where the conversation should go. With the Claude API Go SDK, the `Messages` field of `anthropic.MessageNewParams` has the type `[]anthropic.MessageParam`, so it expects a slice of message values and a string does not fit.

Two helpers, one inside the other, produce a user turn of plain text. `anthropic.NewTextBlock` wraps the words in a text block, and `anthropic.NewUserMessage` wraps that block in a message from the user, as in `anthropic.NewUserMessage(anthropic.NewTextBlock("What is the capital of France?"))`.

The crossword tool's parameters become:

```go
params := anthropic.MessageNewParams{
    Model:     "claude-opus-5-6",
    MaxTokens: 16000,
    Messages: []anthropic.MessageParam{
        anthropic.NewUserMessage(anthropic.NewTextBlock("Write a crossword clue for LANTERN.")),
    },
}
```

Even a conversation of one turn goes inside the slice literal. The struct is then passed to `client.Messages.New` together with a context.